Remote MCP servers, the third-party servers that developers connect to Claude through the Anthropic MCP connector API, provide remote access to various services and tools. That access is delivered through the MCP protocol. The effect is a wider set of capabilities for two groups: the developers who build applications on the Claude API, and the end users of those applications.